Developers at a regional utility complain that Claude Code throws them back to the browser login every hour. Their administrator, Sam, runs a Claude apps gateway against an identity provider (IdP) where `offline_access` is unavailable.

The hourly rhythm comes from `session.ttl_hours`, the lifetime of the gateway's bearer tokens, which defaults to `1`. The CLI refreshes silently before expiry only when the IdP issues refresh tokens. Without `offline_access`, Sam's IdP can't issue them, so there is no silent refresh and each expiry means another login.

The remedy is to raise the value to `8` or `12` in `gateway.yaml`:

```yaml
session:
  jwt_secret: ${JWT_SECRET}
  ttl_hours: 8
```

The gateway reads the file once at startup, so Sam restarts it afterward. The trade-off is that a longer lifetime deprovisions more slowly than a shorter one.